An AI can be set up by a person to operate on its own while acting on that person's behalf. Configuring an AI for this kind of independent work is one of the three ways of engaging with AI taught in Claude Academy's AI Fluency course, and the lesson "Why do we need AI Fluency?" calls it Agency.